Generic output, meaning a default risk calibration, a default review framework, a default escalation matrix and a launch review that treats the company like every other company, is what a generic configuration produces in Anthropic's `product-legal` plugin from the claude-for-legal repository. The cause is that all of the plugin's commands draw on one configuration written during setup. Specific answers, above all what the company treats as a P0 blocker and what it treats as an FYI, let the tool know the house framework. This reasoning comes from the plugin's cold-start-interview skill.